For every run of a sailing club's race-results agent, the developer keeps a side table noting when it began, which setup it used and which files were attached. The table drifts out of date, and it duplicates what Claude Managed Agents already returns.

Fetching a session, one running instance of an agent, yields an object that identifies itself with `type` (always `"session"`), a unique `id` and a human-readable `title`. Times are ISO 8601 strings in `created_at`, `updated_at` and `archived_at`; the last is nullable, so the code must accept null there.

The setup is recorded too. `environment_id` names the environment, the template for provisioning the container, and `agent` is an object with the agent configuration. The `resources` array lists attached files, repos and memory stores, and the `stats` object holds timing statistics. The developer can keep just the session ID and look up the rest.